Three choices sit in front of Daniel, who owns a climbing gym and has received a rent increase from his landlord: accept it, counter with a longer lease, or say he will move. He can list the pros and cons of each, but he keeps getting stuck on what the landlord would do next.

What If the Tactician Built This, a Claude marketplace plugin by Lex from SigmaStudioz, describes a method aimed at that gap. According to its listing, the plugin will "play each real option forward to its end state, including how the other side will answer." For Daniel, that would mean following each of the three choices past his own opening move, through the landlord's answer, to where things finally stand. The plugin's one skill, `what-if-the-tactician-built-this`, is meant for negotiations where the counterparty can respond and a deadline applies.